The `slab/`, `slab-manifest/` and `media/` prefixes can each keep objects that no lifecycle rule in the setup files deletes, in a customer-owned Amazon S3 bucket for Enterprise Frontier Safeguards (EFS, in beta). Under `slab/`, Anthropic looks through each day's objects for only a limited number of days, and whatever it hasn't deleted by then stays. Anthropic's software never deletes under `slab-manifest/`, so objects build up there. Under `media/`, interrupted or repeated writes can leave untracked objects that remain encrypted, and a monthly cleanup can leave them in place.